Priya runs IT for an architecture firm on a Claude Enterprise plan. Several designers keep signing in to their personal Claude accounts from office desks, and her monthly reminder email has changed nothing. She wants the office network itself to admit only the firm's account.

Tenant Restrictions fit this goal. The feature gives IT administrators network-level access control for Claude: people on the corporate network can reach only approved organizational accounts, which stops unauthorized use of personal ones. It is available to members of Enterprise plans and Console organizations, and it also applies to artifacts, including Claude Docs. Priya sets it up by having the firm's network proxy inject the `anthropic-allowed-org-ids` HTTP header, containing the firm's organization UUID, into requests to Claude.